**Typo in my Claude Console Workspace name. Do I have to recreate the whole thing?**

No, you can rename it in place. In the Workspaces list of the Claude Console, click the ellipsis beside the Workspace and choose "Edit details". Two settings are editable there: the Workspace Name and the Color. Correct the name, change the color too if you want, and click "Save" so that the changes take effect. The one exception is the default Workspace of the organization, whose name and color cannot be changed.